There is nothing left to silence when a config is passed as the Claude API credential in the Anthropic Go SDK v2, because the warning that v1 logged is gone. The option that suppressed it now behaves like `option.WithConfig`. That option is `option.WithConfigQuiet`, and v2 marks it as deprecated.